**Q: Our MCP server isn't hosted anywhere. It's a program that gets launched on the user's machine. If I bundle it in a Claude plugin, which apps will run it?**

What you have is a local MCP server, meaning one that the app starts as a command. In a plugin, it loads in two places: Claude Code, and Cowork sessions that run on the person's computer. Chat ignores it.

Note the condition on Cowork: support covers sessions running on the person's own computer. If chat users need your tools, the type that reaches them is a remote MCP server referenced by URL in the plugin's `.mcp.json`. It appears under **Connectors** on the plugin's page in chat and Cowork, and works once the person adds or connects it.